**Same-generation pairing: Opus 4.6 with Sonnet 4.6**

*Our whole stack is pinned to the 4.6 models. Can Opus 4.6 do the work while Sonnet 4.6 gives it planning advice?*

That direction is invalid. In the Claude API advisor tool (beta), the working model is the executor (the top-level `model`) and the consulted model is the advisor (the tool's `model`). A `claude-opus-4-6` executor doesn't accept `claude-sonnet-4-6`, and an invalid pair returns `400 invalid_request_error`. To stay on 4.6, let `claude-opus-4-6` advise itself, or reverse the roles, since a `claude-sonnet-4-6` executor accepts `claude-opus-4-6`.

Beyond itself, a `claude-opus-4-6` executor accepts `claude-mythos-5-2`, `claude-fable-5-2`, `claude-mythos-5-1`, `claude-fable-5-1`, `claude-mythos-5`, `claude-fable-5`, `claude-opus-5-6`, `claude-sonnet-5-6`, `claude-opus-5-5`, `claude-opus-5`, `claude-opus-4-8`, `claude-opus-4-7`, `claude-sonnet-5-5`, `claude-sonnet-5` and `claude-haiku-5-5`. Claude Opus 5.6 requires data retention, so organizations that don't meet that requirement should use `claude-opus-5-5`.